**Configure Third-Party Inference… for a gateway in Claude Desktop on 3P**

**Developer > Configure Third-Party Inference…** opens the window where Claude Desktop on third-party (3P) is pointed at a self-hosted LLM gateway. In the **Connection** section, set **Inference provider** to **Gateway**, then complete the **Gateway credentials** card. **Credential kind** is either **Static API key** or **Helper script**. A static key goes in **Gateway API key**, and a placeholder is entered if the gateway has no key. **Helper script** takes the absolute path to the credential helper. **Gateway auth scheme** is **Bearer** (default) or **x-api-key**. Single sign-on follows a separate setup.